A software vendor uses Enterprise Frontier Safeguards, the Messages API offering that gives eligible organizations Zero Data Retention on Claude's most capable models and leaves review of flagged cases to their own team. Its reviewers work in an in-house ticket queue and want flagged cases to appear there. Several customers have also asked for the same arrangement.

The Safety Cases API handles the queue. It lets the organization's own tools list Safety Cases, read their flagged messages and send the team's response, so the ticket system can perform all three steps.

The customer request maps to Enterprise Frontier Safeguards for customer traffic. It lets an approved company offer the safeguards to its own customers. Two conditions apply: the vendor must be approved, and each customer must be eligible.